**Am I right that audiences built through Claude's Faraday connector can only be filtered on customer behavior, with no demographics?**

No, both are available. Through the Faraday connector, Claude defines a population as a Cohort, which is Faraday's term for such a group, and it builds Cohorts from behavioral predicates as well as demographic ones. A predicate here is a condition that decides who belongs in the population. When defining a Cohort, Claude can draw on Faraday's consumer-data catalog. The connector's tool list includes `create_cohort`, one of the `create_*` write tools that change your Faraday account.